**Design note: a template for Claude API latency reports**

A latency optimization report for a Claude API application has six sections in a fixed order. Everything else about its form is flexible.

1. **Today's speed.** The figure comes from logs. Without them, write "not measured yet"; a timed run measures the current speed beside each change.
2. **Results.** Every configuration listed carries its seconds, its quality, its cost per task and its run count, and says whether it meets the target if one exists. If a lever that costs money was measured, two configurations lead together: the best at or below today's cost, and the best within the cost limit. The first isolates what the changes deliver with no added spending, and the distance to the second is the return on the extra spend.
3. **What was assumed.** Record the scope, the wait being shortened and its percentile, the quality bar, the cost limit, the platform, and where and when the baseline was measured.
4. **Where the time goes.**
5. **What was tried.** List the options examined and what happened with each.
6. **What's left, and the next step.**

Code changes accompany the report as separate diffs, one for each change, which keeps their effects distinguishable. A diff tagged *measured* was both timed and checked on the eval, the project's test tasks with a quality check. A diff tagged *quality not checked* was timed at most. The remaining tag is *proposed*. Diffs are committed only when the user says so.